**Q: My understanding is that the S&P Global earnings preview skill saves financial figures unrounded, with a note of where each came from. Have I got that right?**

That's correct. The `earnings-preview-single` skill in the partner-built S&P Global plugin (Anthropic's `anthropics/financial-services` repository) tells Claude to append each financial line item to `/tmp/earnings-preview/financials.csv` immediately after the call returns. Values go in raw, exactly as returned, with no rounding or converting. The columns are ticker, period, line_item, value and source, and `source` holds the exact MCP function call and parameters. The skill's sample rows look like this:

```
ticker,period,line_item,value,source
D,Q4 2024,revenue,3941000000,get_financial_line_item_from_identifiers(identifier='D',line_item='revenue',period_type='quarterly')
D,Q4 2024,diluted_eps,1.09,get_financial_line_item_from_identifiers(identifier='D',line_item='diluted_eps',period_type='quarterly')
```